**What an RBAC Role ID and its timestamps look like**

The string `rbac_role_016J8xVtKpDq3Wy9ZmN2hR4s`, which opens with `rbac_role_`, is the example ID of an RBAC (role-based access control) Role in the Claude API and is returned in the `id` field. A value such as `2024-10-30T23:58:27.427722Z` is a timestamp, found in both `created_at` and `updated_at` of the same example role. These values come from the sample response of the beta Get RBAC Role endpoint, `GET /v1/organizations/rbac_roles/{rbac_role_id}`, which only Claude Enterprise organizations can call.